`whiteboard_import:write` and `whiteboard_import:write:admin` are the classic Zoom OAuth scopes associated with the Create a new whiteboard by import API, the first for a user's imports and the second for the account's. Their read counterparts, `whiteboard_import:read` (user) and `whiteboard_import:read:admin` (account), cover Get whiteboard import status. All four appear under Whiteboard in the classic scopes reference of the partner-built Zoom plugin for Claude.